**Q: I'm new to security tooling and keep hearing Panther mentioned alongside Anthropic and AWS. In practical terms, what does a customer get to do with it?**

Anthropic's case study on Panther, a security monitoring platform for the cloud, lists what customers can do through Panther's work with Anthropic and AWS. They can create trusted, tailored security alerts with low latency. They can normalize their logs and centralize them in a security data lake. AI analysis helps them identify and prioritize critical security signals. Panther also enables them to decrease mean time to resolution for security incidents, meaning the average time an incident takes to resolve. The AI capabilities involved are powered by Claude in Amazon Bedrock.